# Lab: three layers of abstraction over one Bedrock call

This lab sends "Hello, world" to Claude on a global endpoint of Amazon Bedrock's `bedrock-runtime` three times, with less manual work at each layer. A global endpoint routes requests dynamically, and the `global.` prefix on the base model ID selects it.

**Layer 1: raw HTTP.** With cURL you call the InvokeModel API and supply everything: the AWS SigV4 signing option, the credentials, the model in the URL path, and `anthropic_version` in the JSON body.

```bash
curl https://bedrock-runtime.us-west-2.amazonaws.com/model/global.anthropic.claude-opus-5-6/invoke \
  --aws-sigv4 "aws:amz:us-west-2:bedrock" \
  -u "$AWS_ACCESS_KEY_ID:$AWS_SECRET_ACCESS_KEY" \
  -H "x-amz-security-token: $AWS_SESSION_TOKEN" \
  -H "content-type: application/json" \
  -d '{
    "anthropic_version": "bedrock-2023-05-31",
    "max_tokens": 1024,
    "messages": [{"role": "user", "content": "Hello, world"}]
  }'
```

Notice that the body contains no model name.

**Layer 2: the `ant` CLI.** The region moves from the hostname to the `ANTHROPIC_BEDROCK_REGION` environment variable, and the model moves from the path to a flag.

```bash
ANTHROPIC_BEDROCK_REGION=us-west-2 ant messages create \
  --model global.anthropic.claude-opus-5-6 \
  --max-tokens 1024 \
  --message '{role: user, content: "Hello, world"}'
```

**Layer 3: the TypeScript SDK.** The region becomes the `awsRegion` constructor option of `AnthropicBedrock`, and the model becomes a request parameter. This layer calls Claude Opus 4.6. Install the package with `npm install @anthropic-ai/bedrock-sdk@0` and pin it, because the latest SDK defaults to API version `2026-10-21`. Models numbered 4.6 or lower don't support that version on Bedrock, and requests that send it can return a 400 error.

```typescript
import AnthropicBedrock from "@anthropic-ai/bedrock-sdk";

const client = new AnthropicBedrock({ awsRegion: "us-west-2" });

const message = await client.messages.create({
  model: "global.anthropic.claude-opus-4-6-v1",
  max_tokens: 256,
  messages: [{ role: "user", content: "Hello, world" }]
});
```

**Review question.** Where do the region and the model appear at each layer?